Other people may judge a research project by a different framework than the scientist doing it. To avoid that gap, a scientist should state their belief system explicitly and lead with the metric they want applied, since value depends on the belief system doing the judging. This advice heads the list of key principles in the Optimization Function Selection skill, part of the bio-research plugin in Anthropic's knowledge-work-plugins repository on GitHub.